**Showing a gateway spend limit in the status line**

Users behind a Claude apps gateway can track their spend limit from a Claude Code status line script, which reads JSON on stdin. With Claude Code v2.1.251 or later, the share used is `rate_limits.spend_limit.used_percentage` and the period's reset time is `rate_limits.spend_limit.resets_at`. Dollar amounts need more: Claude Code and the gateway must both be on v2.1.284 or later for `rate_limits.spend_limit.used_usd` (estimated spend), `rate_limits.spend_limit.limit_usd` and `rate_limits.spend_limit.period`. A script should allow for those last three being absent.